Interleaved thinking affects anyone whose Claude agent picks its next action from a tool's output. On Claude Platform the name means thinking that happens between tool calls. With a supported model such as Claude Haiku 5.5, the agent can reason about a result before it acts on it. The feature also explains a visible symptom: when reasoning appears partway through a loop of tool calls, interleaved thinking is producing it.